**Exit code `1` from a bad arguments file in an MCP Inspector load test**

A line that holds something other than a JSON object makes an MCP Inspector arguments file invalid, and so does a file the Inspector is unable to read. In both cases the run exits `1`, and the error name is `load_args_invalid`. The flag involved is `--load-args-file`. Scenario runs have no use for it, since each step defines its own `args`, so pairing it with `--load-scenario` is not allowed.